Unknown and false are different answers to whether a stoppage has a safety implication, and the claude-for-manufacturing plugin's downtime record contract keeps them separate. If a record arrives without its safety flag, `daily-production-report` blocks, treats the flag as unknown and says so. A version 2 record that has the flag but lacks an explanation merely degrades: the flag is displayed with a note that no reason was recorded. The fields involved are `safety_flagged` and `safety_reason`.